Kofi, a data engineer, labels his terminal tabs by environment so that he always knows which one points at staging. Each time he names a Claude Code session, the tab's label changes and he has to type it back in. The progress bar his terminal shows also distracts him.

Claude Code has a setting for each annoyance. `terminalTitleFromRename` can stop both the `/rename` command and the `--name` flag from changing the terminal tab title, so he can name sessions and keep his labels. `terminalProgressBarEnabled` can hide the terminal progress bar, which matters in terminals that support that bar.

Both keys can go in any settings file: user, project, local or managed. Since these are Kofi's own habits, `~/.claude/settings.json` is a sensible home for them.